Questions about how to authenticate to Claude on Bedrock, whether a feature is offered there, or which regions apply depend on which Bedrock integration is meant, since Anthropic documents two. For the integration called Claude in Amazon Bedrock, auth paths, feature availability and regions are all covered at `https://platform.claude.com/docs/en/build-with-claude/claude-in-amazon-bedrock.md`. Code written for it names models with `anthropic.`-prefixed IDs and sends its requests through the SDK client `AnthropicBedrockMantle`.